# Code review: request settings for a Claude API ledger-reconciliation agent

**Change description:** "The agent reads transaction files through tools and reports mismatches. A wrong report costs us far more than extra tokens. I left a TODO to tune a thinking token budget."

**Request body fragment in the change:**

```json
{
  "thinking": {"type": "adaptive"},
  "output_config": {"effort": "medium"}
}
```

**Comment on `thinking`: keep it.** The value `{"type": "adaptive"}` turns on adaptive thinking, the right mode when Claude should be the one deciding when thinking is needed and how far it goes. This agent alternates between reading files and judging what it read, and adaptive thinking places Claude's thinking between tool calls automatically.

**Comment on the TODO: delete it.** Claude sets the depth of its thinking request by request in this mode, and there is no token budget to adjust.

**Comment on `effort`: change requested.** Effort trades thoroughness against token efficiency. `medium` frequently strikes a good balance, but the description says that correctness outweighs cost here, and that is the case for `max`:

```json
{
  "thinking": {"type": "adaptive"},
  "output_config": {"effort": "max"}
}
```

Please check that the model in use supports both parameters.

**Comment on scope.** These two lines do not finish the design. An agent on the Claude API calls for three decisions: which primitives it reaches for, how its tool surface is designed, and how context and cost are managed over long runs. The description says little about the tools and nothing about long runs, so add a short plan for each in a follow-up.